**Q: Since Claude Code's auto mode has safeguards built in, I can stop bothering with an isolated environment, right?**

No, Anthropic continues to recommend using auto mode in isolated environments. Auto mode is the Claude Code permissions mode in which Claude makes permission decisions for you and a classifier reviews each tool call before it runs. According to Anthropic, this reduces risk compared to `--dangerously-skip-permissions`, the flag that bypasses permission checks, but it doesn't eliminate risk entirely. The classifier may still let some risky actions through. So moving from that flag to auto mode lowers your exposure, while Anthropic's advice to work in an isolated environment stays in place.